**Streaming Claude's output on Amazon Bedrock: the stream and its events**

A chat interface that waits for a complete model response can leave its user staring at nothing for 10-30 seconds, while that user expects words to appear immediately. For Claude accessed through Amazon Bedrock, the `converse_stream` function removes this gap. It sends back pieces of text as soon as they are available, while the rest of the answer is still being generated.

The call returns right away, but what it returns is not the answer. It is an initial response holding a `stream` object, which Python code reaches as `response["stream"]`. That object is a generator: it yields events one by one as generation proceeds, and each event carries a small chunk of the overall response.

Events come in several types, and each type has its own purpose. The names to know are `messageStart`, `contentBlockStart`, `contentBlockDelta`, `contentBlockStop`, `messageStop` and `metadata`. A `contentBlockStart` event marks a new content block, and `contentBlockDelta` events hold the generated text.

The sequence for a text response is predictable and always runs as follows:

1. `messageStart`
2. multiple `contentBlockDelta` events containing the text
3. `contentBlockStop`
4. `messageStop`
5. `metadata`

Suppose a user asks a chat app where to host a database. The app's server first receives the initial response from `converse_stream`. Text then arrives in fragments such as "You can", "host a" and "Postgres", each in its own event between `messageStart` and `contentBlockStop`, and the server passes each fragment on to the chat app. The `metadata` event is the last one to arrive.